**The last step of the symlinked home fix in Claude Code's Bash sandbox**

Suppose `~/work` is allowed, the home directory is a symlink that resolves to `/data/you`, and Claude Code's sandboxed commands can't write to the folder. Once the deny entries have been given their real paths, finish by listing each allowed `~/` path a second time in resolved form while keeping the original. The rule `Edit(~/work/**)` gains the neighbor `Edit(//data/you/work/**)`. The plain path `~/work` gains `/data/you/work` in `allowWrite`, and entries inside those paths are duplicated likewise in `allowRead`.